`content` in a Claude Messages API request accepts either of two shapes: a plain string or an array of blocks. Both messages below are valid request forms. Responses don't offer that choice, because the `content` of a response is an array of blocks.

```json
{"role": "assistant", "content": "Hello!"}
```

```json
{"role": "assistant", "content": [{"type": "text", "text": "Hello!"}]}
```